**Q: Which tools come with the Modal connector for Claude?**

There are six:

- `modal_docs_fetch`
- `modal_docs_list`
- `modal_docs_search`
- `modal_environment_info`
- `modal_exec_bash`
- `modal_exec_python`

By name, three of them concern the Modal documentation (fetch, list, search), one concerns environment information, and two are execution tools, one for bash and one for Python. The Modal connector, listed in the Claude marketplace on claude.com, lets Claude work directly in a Modal workspace, where it can run code on GPUs and CPUs, deploy and update apps, and search the Modal docs. All of it stays within the workspace and environments you authorize at sign-in.